**URLs returned by custom tools and `web_fetch` in Managed Agents**

Suppose a custom tool (a `tools` entry with `type: "custom"`) on a Managed Agents agent returns a result containing a link. Whether `web_fetch` may fetch that link depends on a filter over custom tools, and by default no custom tool is excluded: an unset filter shows as null. In the response of the beta Claude API call `POST /v1/agents` (sent with `managed-agents-2026-04-01`), that filter is found in the `web_fetch` config at `url_sources.client_tool_results`.

```json
"client_tool_results": null
```